Product listings don't all state a color, but a developer extracting them with Claude Fable 5.2 wants the color whenever it exists. Leaving `color` optional risks a skip if it sits ahead of a required field. The fix is to put all properties in `required` and declare `color` as `"type": ["string", "null"]`. Doing so uses one of the 16 union-type parameters that a request allows across its strict schemas. This required-plus-`null` approach is the safeguard against lost values in structured outputs on Claude Mythos Preview and models at version 5.5 or lower.